What is a proactive agent, how does Claude Duet differ from the Claude app, and how can Claude Duet be used alongside other Claude products? Anthropic put all three questions on the agenda of a live session about its app for busy professionals, planned for Dec 17, 2026. The webinar was titled "Meet Claude Duet: Your Proactive Agent for Work."